**Agent Skills open standard**

Agent Skills was published by Anthropic as an open standard on December 18, 2025. Skills are repeatable workflows taught to Claude, and Anthropic's reasoning was that they, like MCP, should be portable across tools and platforms. In Anthropic's words, "the same skill should work whether you're using Claude or other AI platforms." The company said it had been collaborating with members of the ecosystem on the standard.